Plugin MCP bundles, the `.mcpb` and `.dxt` files used by Claude Code plugins, unpack to a new location as of version 2.1.325. They now go under the plugins directory instead of `.mcpb-cache` in the plugin's folder, so read-only plugin folders load. A bundle that was fetched by URL downloads again once as a result of the change.